**Q: If someone outside the product team at Clay builds a prototype, how does it ever get onto the roadmap?**

Clay holds quarterly reviews where prototypes are considered and can enter the formal roadmap, according to "The Claude Code guide for startups" (August 20, 2026). The guide says this is how a Clay go-to-market team member built an autonomous agent that visits websites, fills out their lead-capture forms, times how long the response takes, rates the experience and generates a performance report. The reviews are an example of what the guide calls "standup showcases." It notes that the road to getting an idea prioritized is clear for product managers but not as clear for non-technical employees.